Whenever the operator of a veterinary-clinic booking bot wants to check something on Claude Platform, he writes a throwaway program, runs it once and deletes it. He would prefer to type a command in the terminal he already has open.

The Anthropic CLI, Anthropic's command-line tool, serves this purpose. The command is `ant`, and it exposes every API resource as a subcommand. Because coverage extends to all resources, he doesn't have to wonder whether a given part of the API is reachable from the shell or fall back to a script for the less common ones.

Two examples show what commands look like:

```
ant apply
ant beta:sessions connect
```

The first keeps resources such as agents and environments as version-controlled files. The second opens an interactive session viewer. The CLI quickstart covers installing `ant`, authenticating, the command structure and sending a first request.